The `thinking` parameter can be left out of Claude API requests to Claude Opus 5+ and Claude Sonnet 5+, and the result is adaptive thinking, the mode otherwise written as `thinking: {type: "adaptive"}`. The Python SDK request below goes to Claude Opus 5.6 with no `thinking` argument and runs with adaptive thinking:

```python
with client.messages.stream(
    model="claude-opus-5-6",
    max_tokens=64000,
    messages=[{"role": "user", "content": "Analyze this problem"}]
) as stream:
    for text in stream.text_stream:
        print(text, end="", flush=True)
```